A mismatch between the hostname in a git remote and the hostname recorded under **Organization settings > Git providers** is one thing to rule out when Claude Code can't clone from a self-hosted GitHub Enterprise Server instance. The other is unfinished admin setup, or a GitHub App not installed on that repository. An Owner of the Claude organization, on a Team or Enterprise plan, should verify both whenever `claude --cloud` fails with a clone error.